Up to an hour can pass between writing an extension attribute on a user and seeing it take effect in the Claude Office add-in. A user who opens the add-in just after the Microsoft Graph PATCH and finds it looking unconfigured should wait and retry, since nothing has failed. Closing only the taskpane is not enough to force a refresh, but exiting the whole Office app gets a new NAA token at next launch. The cause of this propagation delay is Azure's STS caching claims in the ID token that the add-in reads at NAA sign-in.